"Lead with numbers" is one of four instructions that Anthropic's initiating-coverage skill gives for writing about a company's past results. The other three are to analyze historical performance from the financial model, to discuss revenue, margin and cash flow trends, and to point to specific charts and tables. Together they define the Financial Analysis part of the report in Task 5 of the skill, which is published in the equity-research plugin of the anthropics/financial-services repository.